The triage-nda skill in Anthropic's legal plugin (knowledge-work-plugins repository) lists residuals clauses among the provisions to check in a non-disclosure agreement (NDA). Its preferred position is that the NDA contains no residuals clause at all. If one is present, the skill wants it narrowly scoped in two ways: it should be limited to information retained in the unaided memory of individuals, and it should not apply to trade secrets or patented information.